Extracting a product name and price from "one notebook for $4.50" into a Rust struct is a structured outputs task. With the beta Anthropic Rust SDK and its `schemars` Cargo feature enabled, define an `Order` struct with `product` and `price` fields that derives `serde::Deserialize` and `schemars::JsonSchema`. The call that obtains matching JSON and deserializes it is `client.messages().parse::<Order>(params)`, and `parsed_output` holds the outcome.

```rust
let question = MessageParam::user("Extract the order: one notebook for $4.50");
let params = MessageCreateParams::builder()
    .model(Model::ClaudeOpus5_6)
    .max_tokens(1024)
    .messages([question])
    .build();
let reply = client.messages().parse::<Order>(params).await?;
let Order { product, price } = reply.parsed_output?;
println!("{product}: ${price}");
```